# Registering a tool in the MCP Kotlin SDK

A tool in the Model Context Protocol (MCP) is a function that a language model can call, with the user's approval. In the MCP Kotlin SDK, a `Server` instance gains a tool through `server.addTool`, which takes a `name`, a `description`, an `inputSchema` and a trailing lambda. That lambda is the tool execution handler: it receives the `request`, carries out the tool's logic and returns a `CallToolResult`.

The Kotlin weather server from the "Build an MCP server" tutorial (SDK version 0.16.0) registers its alerts tool this way:

```kotlin
server.addTool(
    name = "get_alerts",
    description = "Get weather alerts for a US state. Input is a two-letter US state code (e.g. CA, NY)",
    inputSchema = ToolSchema(
        properties = buildJsonObject {
            putJsonObject("state") {
                put("type", "string")
                put("description", "Two-letter US state code (e.g. CA, NY)")
            }
        },
        required = listOf("state"),
    ),
) { request ->
    val state = request.arguments?.get("state")?.jsonPrimitive?.content
        ?: return@addTool CallToolResult(
            content = listOf(TextContent("The 'state' parameter is required.")),
            isError = true,
        )

    val alerts = httpClient.getAlerts(state)
    CallToolResult(content = alerts.map { TextContent(it) })
}
```

`ToolSchema` describes the input. Within `buildJsonObject`, every parameter has a `putJsonObject` block of its own, holding a `type` such as `"string"` or `"number"` and a `description`. The `required` list names the mandatory parameters.

The handler's last expression is the successful result. Its `content` is a list of `TextContent` items, and because the helper `httpClient.getAlerts` returns a `List<String>`, the `map` call produces one text item for each alert.

Two tools make up this server. `get_alerts` needs the string `state`, a two-letter US state code such as CA or NY. `get_forecast` needs two numbers, `latitude` and `longitude`, and covers US locations only, since the National Weather Service (NWS) API supplies the data.